As a Claude Code session accumulates more context, the model's attention is divided among more tokens, and old material that no longer matters begins to pull focus from the task at hand. Performance degrades as a result. Anthropic's April 15, 2026 guide to session management in Claude Code, written by Thariq Shihipar, says that using context has "a slight impact on performance" and notes that the effect is often called context rot.